An engineer is moving his company's Claude Desktop deployment from Amazon Bedrock to Claude Platform on AWS. He kept the old model list, changed the provider, and clicked **Test connection**. The test failed with HTTP 404, and the error named the model.

A 404 that names the model means he should check the model ID. Claude Platform on AWS uses the same model IDs as the Claude API, such as `claude-sonnet-5-5`, and the configured value must be one of those instead of an Amazon Bedrock ID. He replaces each Bedrock model ID under **Models** with a Claude API model ID and tests again. Configuration keys with `Bedrock` in their names, such as `inferenceBedrockProfile`, are still correct, because both providers use the same keys.